Several fields on a Control block (`type: "control"`) in Anthropic's Compliance API remote session messages link an event to its context. `request_id` is shared by a request and its answers. `tool_use_id` points to the `tool_use` block concerned, which may not be returned. `tool_name` names the tool; on a `remote_tool_call` it is the name on the computer, which can differ from the `tool_use` block's `name`. All three are null when unknown or withheld. `replay` is true on a copy of an earlier event and null otherwise or when unknown. `truncated` is always false.